**I assumed error strings in tool results were just for my logs, so my browser executor returns "Error: navigation failed" for everything. Does the wording matter?**

It matters, because the text goes to Claude. With the Claude API's browser use tool (`browser_toolset_20260801`), your executor (the code that runs each call in your browser) writes the error content, and that content is what the model has to work with when choosing its next step. Compare these two messages:

```text
Error: navigation failed
```

```text
Error: Navigation to https://example.com/status timed out after 30 seconds. The page may be unavailable.
```

The second one names the URL, the kind of failure, the time waited and a likely cause, all of which can be acted on. The first offers nothing to adapt to. Replace the catch-all string with a specific message per failure.